**What Step 4 of the clinical-trial-protocol skill does, in order**

Step 4 of the clinical-trial-protocol skill (Anthropic's life-sciences repository) lists seven actions:

1. Verify that Step 3 is complete.
2. Perform the sample size calculation, which means asking the user for parameters and running the calculator script.
3. Read the protocol template, taken from metadata, and the shared guidance.
4. Synthesize operational and statistical content for Sections 8-11.
5. Write Sections 8-11 to a new file.
6. Concatenate all protocol sections into one draft.
7. Update the protocol and intervention metadata.